**`skillOverrides` for turning off `/ship` and `/steward`**

`skillOverrides` is the managed settings key under which an organization turns off Claude Code's `/ship` and `/steward` commands. It takes one entry per skill. The skill behind `/ship` is named `ship-local`, so that is the key to set, together with `steward`. This configuration turns off both:

```json
{
  "skillOverrides": {
    "ship-local": "off",
    "steward": "off"
  }
}
```